**Reply to a product manager: can traces show what each Claude Managed Agents session consumed?**

You asked whether our OpenTelemetry spans can rank support sessions by token use, and whether the result can serve as our official usage figure. The ranking is feasible, but spans can't be the official figure.

For the ranking, we collect spans by `anthropic.session.id` and ignore trace boundaries. A customer who comes back later can trigger a request from a new root trace, and with multiagent orchestration on, one session can have several threads. Only the session ID pulls all of that together.

Within a session, we add `gen_ai.usage.input_tokens` and `gen_ai.usage.output_tokens` from three kinds of API span: `anthropic.model_request`, `anthropic.compaction` and `anthropic.session.outcome_evaluation`. Other spans can repeat the same tokens, so they are skipped. You also suggested showing input plus cached tokens as the total. That would overstate it, since the input count already contains prompt cache reads and writes.

Spans can't be the complete record for two reasons. Their delivery is best effort, and a caller can suppress a request's spans by switching off the sampled flag in the `traceparent` header that it sends. The Usage and Cost Analytics API counts requests whether or not they have spans, typically within 4 hours. It can also break usage down per Developer API key when grouped by `api_key_id`, which is how we would notice a leaked key, for example.

My proposal is to use spans for comparing sessions and the Usage and Cost Analytics API for totals. Managed Agents tracing is available on the Claude API, Claude Platform on AWS and Claude Models on Google Cloud (Anthropic managed), for all models.